The MCP Registry is meant to be consumed primarily by downstream aggregators, such as marketplaces for Model Context Protocol (MCP) servers. The metadata it hosts is unopinionated on purpose. Curation and extra metadata, community ratings for instance, are things the downstream aggregators can add on top. The registry, the official metadata repository for publicly accessible MCP servers, is in preview and may see breaking changes or data resets before general availability.